**If I had swapped out the default prompt under the custom-prompt feature on the Claude Code GitHub Action roadmap, I'd have lost the pull request context, wouldn't I?**

No, the plan was designed to avoid that. The item, "Customizable base prompts", appeared in the beta-era roadmap to `v1.0` in anthropics/claude-code-action and promised full control over Claude's initial context. It proposed template variables, placeholders that stand for contextual data inside a prompt, and gave these two as examples of a longer set:

```
$PR_COMMENTS
$PR_FILES
```

As the roadmap described it, users could replace the default prompt entirely while still accessing key contextual data. The roadmap presented this as a planned feature, subject to change.